**Q: Half our requesters forget to tag @Claude. With Claude Tag triage in Slack, how do we keep those posts from slipping through?**

Use the weekly rollup, which is the second of the two Claude Tag triage setup messages and follows the one that gives Claude its standing role. Paste something like this into the request channel:

```text
@Claude every Friday at 3pm, post a summary of this week's requests: how many, top themes, and anything still unrouted, including posts that didn't tag you.
```

The closing phrase does the work you're after. "Including posts that didn't tag you" turns the recap into a sweep, so requests that arrived without a mention still get caught. The rollup appears as a top-level post in the same channel.